Medallion is a company that automates provider credentialing, licensing, and payer enrollment for healthcare organizations. It appears in Anthropic's article "How healthcare organizations use Claude Tag," dated September 14, 2026, as one of three profiled healthcare companies, alongside Insight Health and Tennr. Claude Tag, described there as in beta, brings Claude into Slack as a teammate, and the Medallion profile covers its use in answering engineers' questions about payer rules.